**Who can change what Claude uses in a shared Slack channel**

If Claude Tag's behavior in a channel open to several Slack workspaces needs adjusting, the person to ask is a Claude organization owner. Claude runs on the organization's default settings in such a channel, not on workspace- or channel-specific ones, so the defaults are what must change. The owner edits them in Claude Tag settings, found at `claude.ai/admin-settings/claude-tag`, which Claude's multi-workspace notice links to.